Non-EFS onboarding on Amazon Bedrock is the shorter path for a platform that serves Claude to its own end customers. For a customer who doesn't use Enterprise Frontier Safeguards (EFS), the platform still creates a user profile, which identifies that customer to Anthropic, but leaves out the attestation. No Bedrock project is required. Should the customer's requests be retained, Amazon is the one that stores and reviews them.